**Telling a slide deck from a small website**

A data analyst named Tunde is building a dashboard of what his company's staff create with Claude. Some items are small websites and others are slide decks, and he wants to chart them separately.

Anthropic's Compliance API uses one word, Artifact, for both. An Artifact is either a page or site from a Claude product such as Claude Code, chat or Cowork, or a document made from one of Anthropic's built-in Artifact types, which include Claude Docs, Slides and Design.

Tunde does not need to guess the kind from the content. The `ArtifactListResponse` object, which describes an Artifact, has an `artifact_type` field that says which kind it is. A Claude Doc, for example, has the value `claude_docs`, and a Claude Sheet has `claude_sheets`. Grouping his records by `artifact_type` gives him the categories for the chart.